**Finding users, uses and spend for each skill**

An administrator who wants to know how many people use each skill, how often it runs and what spend it is associated with can read all of that from one kind of row. That row carries `distinct_user_count`, `invocation_count` and `enable_count` for adoption, `estimated_overage_spend`, `attributed_list_price` and `currency` for money, and `chat_metrics`, `claude_code_metrics`, `cowork_metrics` and `office_metrics` for product-level activity. Its type is `AnalyticsSkillActivity`, and the Claude API returns these rows in the `data` array of Get Skill Usage (`GET /v1/organizations/analytics/skills`). Calling it takes a Claude Enterprise plan and a `read:analytics` key.